`publisher` is the Write-holder tier in the Valuation Reviewer managed-agent template of Anthropic's anthropics/financial-services repository. It does not touch the untrusted valuation packages provided by GPs (general partners). It has the `Read`, `Write` and `Edit` tools and no connectors. Its output is a spreadsheet at `./out/lp-pack-<fund>.xlsx`, where `<fund>` is a placeholder in the file name.